**Q: I've got well over 100k cells. My instinct is that scVI needs fewer epochs at that scale and can take bigger batches. Correct?**

Yes, that matches the advice in the scvi-tools skill of Anthropic's bio-research plugin. For large single-cell datasets of more than 100k cells, its scRNA-seq integration reference suggests training scVI, the unsupervised batch-integration model, with `max_epochs=100` because fewer epochs are needed, and with `batch_size=256` for larger batches. It also sets `train_size=0.9`, which it annotates as less validation data, and turns on `early_stopping=True`.

```python
model.train(
    max_epochs=100,      # Fewer epochs needed
    batch_size=256,      # Larger batches
    train_size=0.9,      # Less validation
    early_stopping=True
)
```